Marisol maintains a logistics dashboard and codes with Sonnet 5.5 as her main model in Claude Code. She wanted a second model to weigh in on her work, picked Opus 4.8 for that role, and was told it would not be used:

```text
Advisor set to Opus 4.8
Note: Opus 4.8 is less capable than the current main model (Sonnet 5.5), so the advisor will not activate. Choose a more capable advisor, or switch to a smaller main model.
```

That second model is Claude Code's advisor model. Claude Code ranks the advisor against the session's main model, and when the advisor ranks lower, it keeps the selection but doesn't attach the advisor to the main model's requests. Marisol's choice of Opus 4.8 is therefore still set, yet her Sonnet 5.5 requests go out without it. This pairing has produced the note since v2.1.287; earlier versions attached this advisor.